**`claude-plugins-official` and the default channel allowlist**

`claude-plugins-official` defines the default approved allowlist for Claude Code channels: the channel plugins that it contains are the ones on the list. Channels are MCP servers that push events into a Claude Code session, currently in research preview, and Team and Enterprise organizations must explicitly enable them. A channel that you publish to your own marketplace falls outside that default list, so it still needs the `--dangerously-load-development-channels` flag to run. An admin can replace the default list with the organization's own `allowedChannelPlugins`.